Lena, a developer at a property management firm, has already given her Claude assistant on Google Cloud's Vertex AI a way to read the clock and a way to add days to a date. It now works out when a boiler inspection falls due, yet a manager still has to copy that date into a phone alarm by hand.

She is missing the third piece of the reminder project in the Claude Academy course "Claude with Google Cloud's Vertex AI": the "set a reminder" custom tool. A custom tool is an ability that the developer builds and Claude can call, and this one provides the mechanism that Claude lacks for setting up future notifications. Claude does not know how to set a reminder by itself, however correct its dates are. Once Lena adds this tool beside the other two, Claude can create the reminder for the inspection.